**Checking version, model and account mid-response**

A support engineer named Tomas is filing an internal bug report and needs to note which Claude Code version and model he is running, but Claude is halfway through a long answer that he doesn't want to cut short. The `/status` command fits, since it works while Claude is responding. It opens the Settings interface on the Status tab and lists the version, model, account and connectivity.

Tomas also juggles background sessions, which keep running after being detached from a terminal. The `Session kind` row tells him what he is looking at. In a background session it reads `background job · attached` when a terminal is attached and `background job · unattended` when none is. Any other session shows `interactive`.